The module map for the Electron Meeting SDK is a reference file in the partner-built Zoom plugin for Claude, kept in the GitHub repository anthropics/knowledge-work-plugins at `partner-built/zoom-plugin/skills/meeting-sdk/electron/references/module-map.md`. It lists the reference files for Zoom Electron SDK modules and sorts them under four headings: Bootstrap and auth, Core meeting controls, Settings, and Advanced/optional. Every entry is a Markdown file name that begins with `module-`, such as `module-zoom_auth.md` or `module-zoom_setting.md`.